**Can I skip host key checks for throwaway dev machines?**

*Our boxes come from a Claude Desktop `sshHostCommands` entry and names get recycled. I've always set `StrictHostKeyChecking no` and discarded the keys for disposable VMs. Harmless, right?*

Recycled names are the case where it does harm. For hosts that an `sshHostCommands` command creates, leave SSH host key checking on and maintain a `known_hosts` file for them. When `StrictHostKeyChecking` is `no` or `accept-new` and the key isn't recorded anywhere, a reused host name can take a user to a different machine and no warning appears. Switching from `no` to `accept-new` therefore doesn't remove the risk unless something records the key.